**Cache probe (Claude API): a reference entry**

*Definition.* A cache probe is a scratch script that measures whether prompt caching works for a request to the Claude API. Prompt caching lets a later request read a repeated prefix from a cache instead of paying for it as regular input. Caching is normally verified from usage records, and the probe serves developers who have no such records yet.

*Input.* The probe takes one request that is representative of the project's real calls. It is written for the project's own stack, so it exercises the code that the project actually runs.

*Procedure.* That request goes to the Claude API twice, and both sends are identical byte for byte.

*Output.* Four usage meters are printed for the first request and again for the second:

| Kind | Meter |
|---|---|
| Regular | `input_tokens` |
| Cache | `cache_creation_input_tokens` |
| Cache | `cache_read_input_tokens` |
| Regular | `output_tokens` |

*Failure condition.* When the repeated request reports zero for `cache_read_input_tokens`, nothing was read from the cache, and the script ends with a non-zero exit code.

*Cautions.* The two requests are real model calls that spend real tokens, and a run may execute the project's tools. Run the probe only after the run has been approved, and aim it at a scratch environment when the request's tools mutate state.

*Related check.* The minimum cacheable prefix is set per model, so a short prompt needs re-checking after any change of model to see whether it still caches, or now does.